**Saving a memory note in Claude Code after version 2.0.70**

To add something to memory in Claude Code, a user asks Claude to edit their CLAUDE.md. That approach became the recommended one on December 15, 2025, when Claude Code 2.0.70 dropped the earlier method of quick memory entry, which had been the # shortcut.